A Claude Code mod that watches `session.append` for what `/compact` prints, and matches it on door `command`, was broken by the release of November 30, 2026. Version 2.1.333 rerouted that output so that it arrives by a different door. To keep seeing it on that version, the mod has to match on door `compaction`.